`await foreach` is used at two depths to read the beta tool runner's streams in Claude's C# SDK. `runner.Streaming()` returns a nested async sequence holding one inner stream for each API call, so the outer statement moves through calls and the inner one through events. An event is printed only if it is a content block delta whose delta is text. `runner` comes from `client.Beta.Messages.ToolRunner`.

```csharp
await foreach (var stream in runner.Streaming())
{
    await foreach (var streamEvent in stream)
    {
        if (
            streamEvent.TryPickContentBlockDelta(out var deltaEvent)
            && deltaEvent.Delta.TryPickText(out var textDelta)
        )
        {
            Console.Write(textDelta.Text);
        }
    }
    Console.WriteLine();
}
```